**Q: The Claude Rust SDK redacts its logs, so I can turn on trace for the whole program and paste the output into a bug report. Safe?**

No. Redaction in the Anthropic Rust crate (`anthropic`, public beta) applies only to its own targets: `anthropic`, `anthropic::http`, `anthropic::http::body` and `anthropic::credentials`. Other crates in your program write their own logs, and those can reveal credentials, most of all at the `trace` level.

Whenever logs will be shared, leave the other crates out. This filter turns everything off and then enables only the `anthropic` targets at `debug`:

```text
off,anthropic=debug
```

It also stays below `trace`, the level at which `anthropic::http::body` logs bodies without redacting prompts or personal data.